**`start.sh`, `.claude/settings.json` and `CLAUDE.md` in Sentry autofix**

`start.sh` is the entry point of the Sentry autofix quickstart for Claude Managed Agents:

```bash
cd managed-agents/sentry-autofix
./start.sh
```

It installs or updates the Claude Code Sentry plugin (Sentry's Agent Plugin for Claude Code) and then launches the guided setup. Two files support it. `.claude/settings.json` enables the plugin at project scope. `CLAUDE.md` holds the full setup walkthrough that Claude follows, together with a debugging table and a set of extensions.